# Decision guide: can this Claude Enterprise member be signed out?

A Claude Enterprise organization has two ways to sign a member out of Claude everywhere. One is the beta Admin API endpoint `POST /v1/organizations/users/{user_id}/sign_out`, called with a key that has the `write:members` scope. The other is the **Sign out everywhere** action on the Members page, which owners and the primary owner can use. The target's role in this organization decides the outcome.

| Target | Result |
| --- | --- |
| This organization's primary owner | Refused with 400 `cannot_sign_out_primary_owner` |
| An owner | Allowed |
| A member with the `membership_admin` role | Allowed |
| A member whose custom roles include the permission to manage owners | Allowed |
| A member who is primary owner of a different organization | Allowed, because roles elsewhere don't count |
| Any other member | Allowed |

**If the target is the primary owner,** switching to the Members page doesn't help, because nobody in the organization can do it there either. The primary owner ends their own sessions from their account settings in claude.ai.

**If the target created Admin API keys,** treat those keys as a separate decision. The sign-out leaves API keys working, Admin API keys included. The `write:members` key used for sign-outs likewise outlasts its creator's role change or departure. An Enterprise Admin API key is stopped by deleting it: look first in the **Keys** section of the API settings page in claude.ai, which is **API** under **Organization settings**, and use the API keys page of admin.claude.com when the key isn't listed there.